**Q: What do I actually lose if a QuickDesign video gets generated with Seedance i2v instead of R2V? I've been using the CLI for a while and want specifics.**

According to the QuickDesign skill, you lose three primitives that the skill depends on and that `seedance-2.0-r2v` (reference-to-video) preserves. The first is the `@Image1` reference grammar. The second is the repeatable `--reference-image` flag, used for videos with multiple products. The third is `--reference-audio`, which gives voice continuity across the segments of a multi-segment video. The skill's card for `seedance-2.0-i2v` (image-to-video) warns that i2v "silently forfeits all three," which is part of why the skill keeps R2V as its default for UGC.